**How does an agent get connected to Ambiguous, and how long does setup take?**

Two routes are named in the Ambiguous listing in the Claude marketplace: CLI, meaning a command-line interface, and MCP, the Model Context Protocol. The listing says that agents can get started through either one in under a minute. That time is the listing's own claim about the product. Ambiguous is a workspace of 17 productivity apps for human-AI collaboration, where an AI coworker has its own identity and works in the same apps and on the same data as the people on the team.